# How to Gather PR State for a project-artifact Status Page

Anthropic's project-artifact plugin for Claude Code builds a status page for a project, and for software projects it reads pull request (PR) state with GitHub's `gh` CLI. These are the steps its skill gives Claude.

**1. Settle the inputs.** State is always pulled live, using the repos, author and branch prefix held in the project's config. A first build has no config yet, so it uses the repo in the current working directory, the current `gh` user as author, and whichever prefix the project's branches actually use. Those values are recorded in the config afterwards.

**2. List open PRs twice.** Run one query by author and one by branch prefix, take the union, and remove duplicates by PR number. The prefix query picks up PRs that bots or teammates opened on the project's branches.

```bash
gh pr list --repo <repo> --state open --author <author> \
  --json number,title,url,headRefName,isDraft,mergeable,reviewDecision,reviewRequests --limit 100
gh pr list --repo <repo> --state open --search "head:<prefix>" \
  --json number,title,url,headRefName,isDraft,mergeable,reviewDecision,reviewRequests --limit 100
```

**3. List recent merges.** Use `--state merged --json number,title,url,mergedAt --limit 40` to fill the done rows. A stage that has fully merged is shown as one row reading "N PRs, all merged", without a line for each PR.

**4. Check CI for each open PR worth a row.** The gating state comes from the required checks:

```bash
gh pr checks <n> --repo <repo> --required
```

Failures from advisory bots do not block a PR, and they are mentioned only when someone needs to act on them.

**5. Count unresolved review threads.** Use GraphQL and nothing else, counting the nodes with `isResolved: false` in:

```
repository.pullRequest.reviewThreads(first:100){nodes{isResolved}}
```

The skill rules out REST for this count because resolved threads still carry top-level comments, which makes REST miscount.